A low-risk way to learn quickly whether Claude is reading the right sources is a single manual trial at rotation's end. The team says "run the oncall handoff" to @Claude in Slack, the departing oncall fixes the resulting report, and the arriving oncall puts questions in its thread. Scheduling follows, with a request such as "run the handoff every Monday 09:00", after which each rotation change triggers it without anyone asking. This advice to start with the handoff is step 2 of the suggested rollout in the claude-tag-oncall plugin's README.